The handler in a language-school network's tidy-up job prints "unknown 403". It looked for `error.details.error_code`, found nothing, and logged a message that starts `Your API key can delete this kind of`. The job uses a key made at the Madrid school, and the project belongs to the Lisbon school.

On Claude's Compliance API, this response means the key can delete projects in the new projects experience only inside its own organization, and that organization does not hold the project. A Compliance Access Key (`sk-ant-api01-...`) created in claude.ai after June 2026 is limited in this way: it deletes such projects only where it was created.

The fix is to send the request with a key that covers only the project's organization, here Lisbon. The same 403 can also appear after an earlier call already deleted the project.